`BETA_TRACING_ENDPOINT` names the OTLP/HTTP endpoint for Claude Code's detailed beta tracing. When `ENABLE_BETA_TRACING_DETAILED=1` is also set, logs and traces are sent to this endpoint instead of to the configured exporters. You can set the variable in your shell, in user settings, or in managed settings. Claude Code ignores it in project settings and in local settings.